For a theater company's IT handbook, a developer wants two panels: a history of who edited Claude settings, and a table of what each setting is right now. She plans to fill both from one event log.

The history panel suits the Compliance API Activity Feed. A change that a person saves to a setting is recorded in activities such as `claude_organization_settings_updated`. An admin editing the retention policy, for instance, shows up in that activity type as a `data_retention_periods` update.

The table needs a different call. If Anthropic alters a setting's default, the feed logs nothing, so values inferred from saved edits can be out of date. The Get effective organization settings endpoint returns a setting's current value, and the second panel should read from it.